**Claude Tag API: that's the one for project tags, right? And it does per-person caps too?**

Neither. Three separate tools are involved:

- **Claude Tag API:** changes Claude's settings in Slack. The name is similar, but those settings aren't related to project tags.
- **Spend Limits API:** sets a spend limit on each member. Use it for per-person caps.
- **Project tags (beta, Claude Enterprise):** labels on claude.ai projects, such as `cost_code` set to `CC-4410`, which you set through the Admin API so that reports group usage and cost by your own codes.

If your aim is to see which cost center a project's spend belongs to, use the Admin API's project tag endpoints.